A book club's video app needs two different exit buttons: one for a member who slips out early and one for the moderator who closes the evening for everybody. The hobbyist programmer behind it uses the Zoom Video SDK for Web, where both actions are the same method with a different argument. The video-sdk/web skill in the Zoom plugin, a partner-built plugin in Anthropic's knowledge-work-plugins repository, gives them like this:

```javascript
// Leave session (others stay)
await client.leave();

// End session for ALL participants (host only)
await client.leave(true);
```

Calling `client.leave()` with no argument removes only the caller, and the other participants stay in the session. Passing `true` ends the session for all participants, and only the host can do that. He therefore shows the second button just to the moderator who hosts.